**Managed Agents, raw HTTP: where do model, system prompt and tools go?**

They go on the agent. Under the Claude Managed Agents beta `managed-agents-2026-04-01`, `model`, `system` and `tools` are top-level fields in the body of `POST /v1/agents`, with no wrapper object around them:

```json
{
  "name": "Code Reviewer",
  "model": "claude-opus-5-6",
  "system": "You are a senior code reviewer. Be thorough and constructive.",
  "tools": [
    {
      "type": "agent_toolset_20260401",
      "default_config": { "permission_policy": { "type": "auto" } },
      "configs": [
        { "name": "web_fetch", "enabled": false },
        { "name": "web_search", "enabled": false }
      ]
    }
  ]
}
```

A session, created afterward with `POST /v1/sessions`, points at this agent by its ID. If one particular session needs different values for these three fields, it uses the `agent_with_overrides` form of its `agent` field, which applies to that session only.